**Q: I've used other Claude API endpoints for a while. Which version and beta headers go with the Claude Tag bundle listing call?**

List Bundles, the beta Claude API method at `GET /v1/organizations/claude_tag/bundles`, accepts two such headers, and both are marked optional. `anthropic-version` is a string, and `anthropic-beta` is an array of AnthropicBeta values. The documented curl example sends these values:

```
anthropic-version: 2026-10-21
anthropic-beta: experimental-claude-tag-2026-10-21
```

If you are adapting a request written for another endpoint, compare its header values with these two. The same example authenticates with a third header, `Authorization: Bearer $ANTHROPIC_API_KEY`, which carries the API key from an environment variable.